Whether **Test setup** has passed, whether a workspace uses the bucket, and how the latest check went are reflected in the label that the Claude Console gives your own Amazon S3 or Google Cloud Storage bucket under Enterprise Frontier Safeguards (beta):

- No passing **Test setup** yet: **Needs setup**.
- Test passed, with no workspace using the bucket: **Ready**.
- A workspace set to use the bucket: **Active**.
- Most recent check not passed: **Failed last check**.